**Q: I've been putting my key in `x-api-key` out of habit. How does Anthropic's own example authenticate the compliance call that deletes a project document?**

Anthropic's example for the Compliance API's Delete project document endpoint passes a compliance API key as a bearer token in the `Authorization` header and sets `anthropic-version` to `2026-10-21`:

```bash
curl https://api.anthropic.com/v1/compliance/apps/projects/documents/$DOCUMENT_ID \
    -X DELETE \
    -H 'anthropic-version: 2026-10-21' \
    -H "Authorization: Bearer $ANTHROPIC_COMPLIANCE_API_KEY"
```

The endpoint does list `x-api-key` among its headers, but as an optional string, and the example does not send it. The key in the example comes from the variable `ANTHROPIC_COMPLIANCE_API_KEY`. Be careful when trying it out, since the request deletes the document permanently.